`name` is the single field that `POST /v1/organizations/rbac_groups/{rbac_group_id}`, the Admin API's update endpoint for a Claude Enterprise group, is able to change. The endpoint does not attach roles to the group and does not alter who belongs to it. Groups provisioned by an identity provider (`source_type: "scim"`) cannot be renamed this way and return 400. The key needs `write:rbac_groups`. With the Anthropic Python SDK:

```python
client = anthropic.Anthropic()

group = client.beta.organization.rbac_groups.update(
    "rbac_group_01UvWxYzAbCdEfGhIjKlMn", name="Platform Engineering"
)
```